The one volunteer programmer at a food bank is building a grant-finding assistant. It has to look up funding announcements, read a funder's page and do some arithmetic on budgets. He has no servers to spare and no time to maintain a crawler or a sandbox.

Server-side tools on the Claude API cover this. They are Anthropic-provided tools that run entirely on Anthropic infrastructure, and they include code execution, web search and web fetch. The setup is to declare them in the request's `tools` parameter, after which Claude handles the rest. Web search finds the announcements, web fetch retrieves a specific URL, and code execution runs the calculations in an Anthropic-hosted container.

Client-side tools such as bash, text editor and memory work differently. Anthropic defines them, but the developer's own application code has to execute their calls.